Retries are set higher than usual in Anthropic's example Python async tool loop for the Claude Messages API. Its client retries a failed request up to 10 times, while the SDK's default is 2. The loop keeps slow tool calls running in the background between requests, and the extra attempts mean that a short API overload doesn't end the loop while such a call is still running.